**A scheduled task's `SKILL.md` path (Claude Code Desktop)**

`~/.claude/scheduled-tasks/<task-name>/SKILL.md` is the file where the prompt of a local scheduled task in Claude Code Desktop can be edited on disk. With the `CLAUDE_CONFIG_DIR` variable set, look for `scheduled-tasks/<task-name>/SKILL.md` under that directory instead. Open the file, change the prompt, and the change takes effect on the task's next run.